**Connect storage dialog, from provider to test**

The **Connect storage** dialog connects an Amazon S3 bucket in the Claude Console for Enterprise Frontier Safeguards (EFS, in beta) customer-owned storage. Its steps run in this order:

1. Select **Amazon S3** and click **Continue**.
2. Enter the AWS account ID, the AWS region, and a **New bucket name**, which must not be the name of a bucket that you already own.
3. Under **Create in AWS**, select **CloudFormation**, **Terraform**, or **Your own tooling**.
4. Click **Test setup**, which lists anything to fix.

Anyone who has already run the **Create in AWS** file goes directly to **Test setup**.